**Which errors caused by huge sessions are worth retrying on the Compliance API local session messages endpoint? Short version please.**

Very large sessions can produce two errors on this Claude Enterprise endpoint, and they need opposite handling.

- **400, with a message that the page is too large to read:** do not retry the request.
- **429, with `error.details.error_code` set to `transcript_read_server_busy`:** retry. Wait the number of seconds given in the `retry-after` header, then send exactly the same request. If it carried a `page` cursor, keep that same value.

Despite the status code, this 429 does not mean that your organization went over a rate limit. Read `error.details.error_code` before your code classifies a 429 as a rate-limit violation.